**An import that stalls behind the firewall**

A network engineer named Sven tightened outbound rules the week his employer deployed Claude Desktop on 3P, which sends inference through the company's cloud provider. Now staff report that fetching their old claude.ai chats fails.

While a user signs in and fetches an export, the import wizard needs access to five hosts:

- claude.ai
- hcaptcha.com
- *.hcaptcha.com
- api.anthropic.com
- storage.googleapis.com

Sven should keep these open until the cutoff date, the last day users can access work in claude.ai, which the organization sets itself. Users are meant to run the import again on that day to pick up newer chats. Importing an export file that's already downloaded needs none of these hosts, although file import is off when import is limited to specific organizations.